Claude Cowork lets a user review Claude's approach before a task runs. The request goes in the prompt itself: the user asks Claude to share its plan and wait for an OK. For a revenue-versus-economy analysis built from board decks and FRED data, the prompt could end with a line such as "Share your plan and wait for my OK before you start."